# How to change an agent's system prompt on Amazon Bedrock with curl

This procedure replaces the system prompt of a Claude Managed Agents agent on Amazon Bedrock through the beta Update Agent endpoint.

**1. Collect the agent's ID and version.** The ID becomes the `agent_id` path parameter of `POST /anthropic/v1/agents/{agent_id}`. The current `version` comes from a create or retrieve response.

**2. Write the new prompt.** The `system` field accepts up to 100,000 characters. If the agent's `description` should change too, add it to the same body and keep it within 2,048 characters. Either field is preserved when omitted and cleared by null.

**3. Send the signed request.** The call is signed with AWS SigV4 and carries both the `anthropic-version` and `anthropic-beta` headers:

```bash
curl https://bedrock.$AWS_REGION.amazonaws.com/anthropic/v1/agents/$AGENT_ID \
    -H 'Content-Type: application/json' \
    -H 'anthropic-version: 2026-10-21' \
    -H 'anthropic-beta: managed-agents-2026-04-01' \
    --aws-sigv4 "aws:amz:$AWS_REGION:bedrock" \
    --user "$AWS_ACCESS_KEY_ID:$AWS_SECRET_ACCESS_KEY" \
    -H "x-amz-security-token: $AWS_SESSION_TOKEN" \
    -d '{
          "system": "You are a research agent that summarizes findings in short bullet points.",
          "version": 1
        }'
```

**4. Understand the version check.** The `version` value guards against concurrent overwrites. It must be at least 1, and the request fails when it differs from the version that the server currently holds. After such a failure, retrieve the agent again to see its current state and version before resending. Dropping `version` from the body, or setting it to null, turns the check off and applies the update unconditionally.

**5. Read the result.** A 200 response contains a `BetaManagedAgentsBedrockAgent` object, where the `system` field shows the prompt now stored.